A developer relations lead has been asked to run a competitive agent session alone, with no engineer on standby, and she wants to know how much infrastructure she must look after. The presenter runbook for Agent Battle (`agent-battle/HOST.md` in Anthropic's anthropics/cwc-workshops repository) says a host needs exactly one thing: the event server, deployed somewhere with a stable public URL.

Agent Battle is a workshop in which Claude Managed Agents drive participants' Minecraft bots, and the event server is what the bots connect to. Once it is deployed, her remaining jobs happen in a web admin panel. She opens the scoring window there, resets the board there and watches who is connected there. According to the runbook, this takes no shell, no SSH and no on-call engineer.